Claude Workload Identity Federation paired with Idira Secure Workload Access (SWA), Idira's SPIFFE implementation, supports three kinds of hosting: Kubernetes pods, virtual machines and bare-metal hosts. Kubernetes is not a requirement. The condition is that the SWA Agent runs on the workload's host. Wherever it does, the workload can trade its SWA-issued JWT-SVID identity token for an Anthropic access token and call the Claude API.